**Why a finished Claude Desktop migration entry can change**

A user who counted as migrated from a cloud provider to Claude Enterprise can show a different status later. Updating Claude Desktop, or Anthropic enabling an additional migration step, can send a finished entry from `complete` back to `in_progress`. A user who had nothing to migrate may also start chats or sessions with the cloud provider afterward, which changes an entry that carried the reason `no_third_party_sessions` or `no_third_party_profile`. Both kinds of change appear in the status file `history-import-status.json`, available in Claude Desktop 4.16336.0 and later.